**Validate tool calls**, the Inference hooks switch that sends the tool calls in Claude's responses to a Claude Enterprise organization's AI security server, keeps sending them in shadow mode. Shadow mode is the state in which the server returns verdicts on live traffic and a deny blocks nothing. The server receives tool call frames, the messages that describe those calls, and can answer allow or deny, but no tool call is blocked. The switch is on by default and works only while **Check prompts and tool calls** is on.